Devon maintains an internal plugin marketplace for Claude Code, a catalog his colleagues install plugins from. One plugin has a name left over from a project that was rebranded. He has delayed changing it because he expects to message forty people asking each to edit their settings by hand.

The marketplace `renames` map removes that chore. Claude Code 2.1.193 (June 25, 2026) improved plugin auto-rename so that `renames` maps in a marketplace are followed automatically, and the user's settings are updated to the plugin's new name.

Devon records the rename in his marketplace's `renames` map. Colleagues running 2.1.193 or later get their settings updated by Claude Code itself. Anyone unsure of their version can check it with `claude --version`, since the automatic behavior began with that release.